**Q: We have four structure predictors installed. My reading is that Binder Gauntlet shouldn't use all of them while designing, and that some are better saved for the end. Have I got that right?**

Yes. For screening, Anthropic's Binder Gauntlet guide requires at least two structure-prediction programs from AlphaFold2-multimer (ColabFold), Boltz-2, Chai-1, ESMFold2 and Protenix. The `binder-gauntlet` workflow has Claude use two of them during design. The guide then says that ideally you hold back one or two more for the final check.

With four from that list, you could, for example, use Boltz-2 and Chai-1 during design and keep ColabFold and Protenix for the final check. Holding predictors back is described as the ideal; the stated minimum is two.